Healthcare admins cannot flip a single switch to stop Claude from using members' own tools inside Slack channels. After a member gives permission, Claude Tag, Anthropic's Claude app for Slack channels, can draw on that member's claude.ai connectors to handle the member's requests, and no organization-wide setting disables this completely. When listing the tools that must never contain protected health information, the organization should therefore include members' remaining, unrestricted personal connectors.